**Pilot file layout in `/claude-api build-eval`**

The pilot file layout in the `/claude-api build-eval` workflow, which builds an eval for a Claude-powered app, matches that of a full run. A grading pilot, a few trial-graded cases, is written like this:

```
.claude/hillclimb/<flow>/baseline/
  results.jsonl
  traces/<id>_rep0.json
```

The report builder is then run on the flow directory and produces `report.html`. The app's owner reviews the pilot in that report, not in a chat summary.